A researcher who wants to know how to pace a problem-selection effort can follow a plan with four time horizons: this week, this month, this quarter and this year. The shorter horizons cover setup and planning, and the longer ones cover carrying out the project. That four-part getting-started plan comes at the end of Skill 9, the Meta-Framework, one of the reference files of the scientific-problem-selection skill. The skill belongs to the bio-research plugin, which Anthropic publishes in its knowledge-work-plugins repository on GitHub.